The pilot, in the claude-api skill's `/claude-api build-eval` workflow, is an early run of the eval that may cover only some of the cases. It can be reused as the baseline in one situation only: when it already went through the whole input set. In every other situation the full set has to be run against the model the user cares about. The HTML report, `report.html`, is built after that complete baseline exists.